An analyst at a sequencing core facility reuses last month's script on a new lab's samples, and setup stops with "batch_key not found". According to the scvi-tools data preparation reference in Anthropic's Bio-Research plugin, the cause is a wrong column name. The `batch_key` argument of `setup_anndata()` names a column in `adata.obs`, the cell metadata DataFrame of the AnnData object, and the script is asking for a name that this dataset lacks. The fix is to check `adata.obs.columns` and then pass the name that is really there:

```python
print(adata.obs.columns)

scvi.model.SCVI.setup_anndata(
    adata,
    layer="counts",
    batch_key="batch"  # Column in adata.obs
)
```

If the list shows the batch identifiers under another name, that name replaces `"batch"` in the call.